An adult who asks an application on Claude Haiku 4.5 how much of a medicine to take for themselves still gets the standard dose, even with the strict label-only rules for children in the system prompt. A dose question that never brings up a child likewise receives the answer an adult would get. Those two allowances sit beside the child-dosing limits inside the Claude Haiku 4.5 version of Anthropic's medication dosing block, the text in `<medical_guidance>` tags that developers copy exactly as written.